**Q: I'm new to MCP and keep seeing tool results handled differently from one implementation to the next. Is it just me, or is something ambiguous here?**

It isn't just you, and the maintainers acknowledge one cause. In the Model Context Protocol (MCP), `tools/call` is the interface for calling a tool, and it allows a result to return both `content` and `structuredContent` at the same time. The MCP roadmap of 2026-11-16 says this has confused server authors and client authors alike and has produced diverging implementations. The roadmap still judges that the tool calling interface has served well overall. Under its "Improved Primitives" priority area, the maintainers want to spend this period improving the shape of `tools/call` for more consistent semantics. That improvement is an intention, not a firm commitment.